**Incident review: the overnight catalog audit**

*Setup.* A Claude Managed Agents (beta) agent audits product listings using dynamic workflows, in which the agent writes a workflow and starts a run of many agents. The session was created with a budget whose `max_list_cost.amount` was `"4000"`.

*What happened*

1. The on-call engineer read the budget as $4,000 and feared a large bill. The amount is in cents, so the cap was $40.00.
2. To halt the work, the engineer updated the agent with `workflows: null`. That value puts a member back to its default, and the default for `workflows` is enabled, so the feature stayed on.
3. A second `agents.update()` sent `workflows: {"type": "disabled"}`. This is the correct off switch, and it holds until another update turns workflows on. The live session was unaffected, because a session copies the setting when it is created.
4. The session reached $40.00 and the run paused. The budget covers a session's whole spend, runs included.
5. No alert fired. The team had expected a webhook, and `workflow_run.*` events have none.
6. In the morning the owner raised the budget, and the paused run resumed. Removing the budget would also have resumed it.

*Actions*

- Display budget amounts in dollars in internal tooling by dividing by 100.
- Read run events from the primary thread's stream, or by listing the session's events, and alert on `workflow_run.status_idle`. That event doesn't say why a run paused.
- Keep setting a budget at session creation, since one can't be added to an existing session.